**Q: My monitoring alerts on HTTP errors. Will that catch a structured outputs schema failure on the Claude API?**

Generally not. On models later than Claude 5.5, a schema mismatch can be reported as a stop reason inside a response with status code 200, which isn't an error. The body has `stop_reason: "schema_enforcement_failed"`, and `stop_details` is `null`. That empty value appears as `None` in the Python SDK, `nil` in Ruby, and `Optional.empty()` in Java. When you stream, read the stop reason from the `message_delta` event.

Some platforms and features are exceptions. Amazon Bedrock, for example, returns a 400 error or ends the stream with an error. Outside those exceptions, monitor the stop reason itself to see these failures.